**A coding error message for someone who doesn't code**

On his first day, a new HR coordinator opens Claude on a brand-new laptop and types a question in the Claude tab. The session won't start, and the app says **Couldn't download Claude Code**. He never asked for a coding tool and wonders whether he clicked the wrong thing.

He didn't. Claude Desktop on third-party (3P) downloads the Claude CLI binary, its agent helper, from `downloads.claude.ai`. When that download fails and the device has no earlier version, sessions in the Claude tab fail to start with one of these messages:

- **Couldn't download Claude Code**
- **Couldn't install Claude Code**
- "Host Claude Code binary not available. Check that the download completed."

Starting a new conversation or task makes another attempt. If the same message returns every time, the usual cause is a proxy, secure web gateway, or web filter.